**Status of `thinking.type: "enabled"` with `budget_tokens`**

`thinking.type: "enabled"` with `budget_tokens` is the manual configuration for Claude's extended thinking, and it is being phased out. It is deprecated on Claude Opus 4.6 and Claude Sonnet 4.6. Claude Opus 4.7 and later models, including Claude Opus 5 and Claude Sonnet 5, do not support it and reject such requests with a 400 error. On all of these models, use `thinking.type: "adaptive"` with the effort parameter instead. In Python on Amazon Bedrock, adaptive thinking with visible reasoning is set like this:

```python
additional_model_fields["thinking"] = {
    "type": "adaptive",
    "display": "summarized"
}
```